Viewing an app while it is still being built, asking questions about the project, and refining the app through conversation are three things a Claude user can do with one marketplace plugin. The view comes from a live preview URL available as the app builds, and the questions go to Replit Agent. These abilities are described in the Claude marketplace listing for Replit's MCP (Model Context Protocol) server, which also claims that users need no coding experience.